**My team reaches Claude through Google Cloud, the Anthropic managed offering. What address do I POST to for sending events to a Managed Agents session?**

For the beta Send Events endpoint on Google Cloud (Anthropic managed), the URL is:

```
https://claude.googleapis.com/v1/projects/$ANTHROPIC_GOOGLE_CLOUD_PROJECT/locations/global/workspaces/$ANTHROPIC_GOOGLE_CLOUD_WORKSPACE_ID/invoke/v1/sessions/$SESSION_ID/events
```

Three values go into the path: your Google Cloud project after `projects/`, your workspace ID after `workspaces/`, and the session ID after `sessions/`. The location in Anthropic's example is `global`. After the `invoke` segment comes the familiar `/v1/sessions/$SESSION_ID/events` ending used on the Claude API. With the workspace in the path, the Google Cloud example sends no `anthropic-workspace-id` header, which the Claude Platform on AWS example does send.